For a turn to count after you've edited the conversation by hand, Claude's message and a matching tool result both have to be placed in the history by your own code. Nothing adds them automatically in that iteration, and the validity of the conversation now rests on what you supply. The rule applies to the beta tool runner in the Claude SDKs, which automates the tool-use loop. Modifying its messages from within the loop body is called taking over message history.